An engineer at a concert venue has sped up her ticketing assistant by running its seat-map, price, and parking lookups simultaneously. She is now adding tools that reserve a seat and charge for it, and she is unsure whether they belong in the same batch.

In the Messages API, parallel tool use lets one Claude response hold several `tool_use` blocks, each a request for one tool, and her code decides how to run them. Running calls at the same time is usually safe when they only read data and don't depend on each other, which describes her three lookups. When tools change data, or must go in a set order, it might be better to run them one after another. Reserving and charging both change data, so they are candidates for sequential execution. Either way, every call gets one `tool_result`, and all results go in one user message.